**Q: We're moving about forty developers from Claude Console API access to Claude Enterprise. How do I export everyone's Claude Code session history so it isn't lost?**

You don't need to export it. Claude Code CLI sessions are stored locally on each developer's machine, so that history isn't part of the migration. The organization provisions a Claude Enterprise account for every user. Then each developer who is currently authenticated against the Console organization re-authenticates against the Enterprise one: run `claude`, run `/login`, select "Claude account with subscription", and choose the Claude Enterprise organization.

Have developers remove leftover Console credentials first, such as an `ANTHROPIC_API_KEY` environment variable. Those silently take precedence over the new login, and usage keeps billing to the old Console organization.